Picking among Anthropic's related reporting APIs is a matter of the question being asked. Organization-wide token usage and cost point to the Usage and Cost Analytics API. Audit and activity data point to the Compliance API. When the goal is to understand how a team develops software with Claude Code and to optimize that workflow, the match is the Claude Code Analytics API, which requires Admin API credentials.